Precision and recall are reported on the positives in a confusion-matrix eval of a Claude app, where the dataset holds cases labeled positive and cases labeled negative. Precision is the share of positive predictions that were correct, and recall is the share of labeled positives that the app caught. Specificity is reported on the negatives: it is the share of labeled negative cases that the app correctly treated as negative.